**When is it safe to execute the tool?**

*Building an agent loop over streamed Claude Messages API responses. What signal says Claude finished its turn by calling a tool?*

The stop reason in the `message_delta` event near the end of the stream. When the response ends in a tool call, that event carries `"stop_reason":"tool_use"`, and `message_stop` comes next. In this example the same event also reports `usage.output_tokens`:

```sse
event: message_delta
data: {"type":"message_delta","delta":{"stop_reason":"tool_use","stop_sequence":null},"usage":{"output_tokens":89}}

event: message_stop
data: {"type":"message_stop"}
```

The opening `message_start` event has a `stop_reason` field as well, but its value there is `null`, so it can't drive this decision. Run tool calls only when the stop reason is `tool_use`.